`HTTPXClientInstrumentor`, from OpenTelemetry's `opentelemetry.instrumentation.httpx`, and Sentry's `HttpxIntegration` are tracing and APM (application performance monitoring) instrumentation that works by patching `httpx`. After the `anthropic` Python SDK is upgraded from 0.x to 1.x, instrumentation of this kind silently stops seeing SDK traffic. Version 1.x makes its HTTP calls with `httpx2`, the maintained fork, so a patch on `httpx` no longer observes them.

```bash
rg -n -F -e HTTPXClientInstrumentor -e opentelemetry.instrumentation.httpx -e HttpxIntegration
```